**Question: We cache Claude file IDs in our database and reuse them for weeks. I figured that once a file times out, Claude would simply answer without it. True?**

That's mistaken. A Messages API request that references an expired Files API file fails.

Expiry in the Claude Files API is optional and is set at upload with `expires_in_seconds`, from 3,600 seconds (1 hour) to 7,776,000 seconds (90 days). It can't be changed afterward. With the Python SDK's `client.files` (0.124.0 or later, no beta header), the upload result carries `expires_at`, which is `None` when the file has no expiry.

Store `expires_at` next to each cached ID and check it before you use the ID as `file_id`. If the time has passed, upload the file again and reference the ID that the new upload returns.